Feedback triage at a note-taking startup is handled by an agent, and someone pastes its findings into Linear by hand. A Python developer wants the current conversation connected to Linear directly.

With Claude Managed Agents (beta, header `managed-agents-2026-04-01`), the Python SDK's `client.beta.sessions.update` replaces a session's tools and MCP servers, the external servers that supply tools:

```python
client.beta.sessions.update(
    session.id,
    agent={
        "tools": [
            {"type": "agent_toolset_20260401"},
            {"type": "mcp_toolset", "mcp_server_name": "linear"},
        ],
        "mcp_servers": [
            {"type": "url", "name": "linear", "url": "https://mcp.linear.app/sse"}
        ],
    },
)
```

The `mcp_servers` entry gives the server's `name` and `url`, and the toolset's `mcp_server_name` matches that `name`. Both arrays replace the previous values, so anything worth keeping must be listed. The call needs an `idle` session with no open workflow run, and it leaves the underlying agent unchanged.